A freelance developer named Tomás is checking an agent for a travel agency. His custom tool is called `FindHotels`, but when he listed the tools whose returned links the agent may open, he typed `findhotels`. He wonders whether the capital letters matter.

They do. In the Claude Managed Agents beta API, a tool in an "only" or "except" list of a web_fetch URL source filter is named by a `BetaManagedAgentsWebFetchURLSourceToolReference` object, and its `name` field is compared exactly. Upper and lower case letters are different, so `findhotels` is not the same name as `FindHotels`. The corrected entry copies the tool's spelling:

```json
{"type": "tool_reference", "name": "FindHotels"}
```

The field also has length limits: `minLength` is 1 and `maxLength` is 128. An empty string is too short, and a name of 129 characters is too long.